A developer at a bike-rental chain keeps a small tool server on her laptop and wants Claude to call it without opening a public port. MCP tunnels on Claude Platform, in research preview, cover this case. In the local Docker Compose quickstart, a proxy container terminates the tunnel's inner TLS and routes requests to private MCP servers. Its settings live in `config/mcp-proxy.yaml`, written here from bash so that `${TUNNEL_DOMAIN}` becomes the domain copied from the Claude Console:

```bash
cat > config/mcp-proxy.yaml <<EOF
listen_addr: ":8080"
tunnel_domain: ${TUNNEL_DOMAIN}
tls:
  cert_file: /data/tls.crt
  key_file: /data/tls.key
routes:
  echo: http://hello-mcp:9000
EOF
```

`listen_addr` puts the proxy on port 8080, and `tunnel_domain` names the tunnel. The two `tls` entries point at the server certificate and its key, signed by a CA she controls. The `routes` map starts with one entry, `echo`, for the sample server.